A solo financial planner tends to spend so long on the economy that her client meetings run out before anyone agrees on what happens next. She wants a running order with times attached.

The Talking Points step of the `client-review` skill has Claude generate one. The skill is in the `meeting-prep-agent` plugin of Anthropic's `anthropics/financial-services` GitHub repository, and its agenda has five timed parts:

1. Market overview (2-3 min): brief macro context and outlook
2. Portfolio performance (5 min): how the portfolio did and why
3. Allocation review (5 min): whether any rebalancing is needed
4. Planning updates (5-10 min)
5. Action items (5 min): what will be done before the next meeting

The market overview gets the shortest slot and planning updates can get the longest. Action items have their own five minutes at the close, which is the part she has been losing.